"Who exactly can step into these roles?" asks a customer of a call-center software vendor, looking at the roles Anthropic uses to store transcripts and review files in the customer's own Amazon S3 bucket. The trust policy answers it. In the Terraform setup file for Enterprise Frontier Safeguards (EFS) on Claude Platform, the transcripts and review roles allow Anthropic's principal to call `sts:AssumeRole` only when all of these hold:

- `aws:PrincipalOrgID` equals Anthropic's AWS organization ID.
- `sts:ExternalId` equals the file's external ID.
- `sts:SourceIdentity`, by which the caller names its purpose, is one of that role's source identities.
- `aws:PrincipalArn` fits the role's own caller pattern (`each.value.caller_pattern`, under `ArnLike`).
- `aws:PrincipalArn` does not match the pathed-roles pattern (`local.pathed_roles`, under `ArnNotLike`).

A second statement, `AnthropicRolesNameTheirPurpose`, allows `sts:SetSourceIdentity` under the same conditions except the external ID, which it does not check.